Marcus, a freelance copywriter, has opposite complaints on different days. On Monday Claude skipped two of his instructions for a brochure. On Thursday he asked for a tagline, waited longer than he wanted, and received extra material he never requested.

Both problems can be addressed in the same place: Claude's model menu, next to the send button, which holds two adjustable settings. The first is the model, which determines the level of capability. Marcus can switch up to a larger model like Opus or Fable, or down to a less capable one like Sonnet. The second is the effort level, a signal of how hard that model should work. These settings help when results fall short (missed instructions, unfinished work, low quality) and when Claude gives more than needed (longer waits, longer answers, unrequested work). He changes one at a time, starting with effort.